**Anonymized or de-identified data from Claude consumer plans**

Anonymization or de-identification is a step that Anthropic may apply to the personal data of people who use Claude's consumer products, such as Claude Free, Pro and Max, including Claude Code from accounts on those plans. Anthropic may do this for research or statistical purposes. In that case, it may retain the information for longer.